**Skipping ahead to the code, then doing it twice**

A startup founder on a Claude Enterprise seat wants to stretch her usage in Claude Code, so she skips any discussion and asks for a large feature outright. The result heads in the wrong direction. She reverts it, explains the misunderstanding over several messages and asks again.

Going straight to code cost her more. Asking Claude Code for a plan before a big change takes a few hundred tokens. A wrong 400-line diff that gets reverted and regenerated costs thousands of tokens, paid twice, plus the turns spent explaining what went wrong.

Next time she can switch to Plan Mode or simply ask for the plan up front:

```text
Before changing anything, list the files you'll touch and what you'll do in each.
```

Correcting that short list is far cheaper than discarding a finished diff.